**Exam question with marking scheme: instrumenting the advisor's limits**

*Question (6 marks).* A team uses the Claude API advisor tool (`advisor_20260301`, beta), in which a `claude-sonnet-5` executor, the request's top-level model, consults a `claude-opus-5-5` advisor named in the tool definition. The definition sets `max_uses` and `max_tokens`. The team proposes (a) one dashboard counter, incremented whenever an `advisor_tool_result` block has `stop_reason: "max_tokens"`, to track "any cap reached", and (b) extra work to tell the advisor how much output it has left. Evaluate both proposals.

*Marking scheme.*

**Part (a), 4 marks**

- 1 mark: the counter sees only the output cap. `stop_reason: "max_tokens"` marks a call whose thinking and text together reached `max_tokens`.
- 1 mark: going past the per-request consultation cap is reported elsewhere, in the block's `content`.
- 1 mark: the exact object is given:

```json
{"type": "advisor_tool_result_error", "error_code": "max_uses_exceeded"}
```

- 1 mark: `content` is described as a union in which this error object is one member, so the monitoring code has to test for that member before treating `content` as advice.

**Part (b), 2 marks**

- 1 mark: the server already provides this information. When the tool definition has `max_tokens`, it places a remaining-tokens budget block in the advisor's prompt.
- 1 mark: the block's purpose is stated, namely that the advisor (Claude Opus 5.5 here) self-shapes its output toward the cap. The cap can still be reached, so the counter in (a) remains useful for that one condition.

*Common error.* Candidates often write that `max_uses_exceeded` is a `stop_reason` value. It is the `error_code` of the `advisor_tool_result_error` object.